**No drive letters in the folder picker**

Amelie is a graduate student whose simulation code is in Ubuntu under WSL 2 on her Windows laptop. She selects Ubuntu for a new session in the Code tab of Claude Code Desktop. Two things surprise her: the start is slower than usual, and the folder picker shows Linux paths.

Both are normal for a WSL session, which runs Claude Code inside the distribution. The first session in a given distribution takes a little longer because Claude sets itself up inside it. The session then begins in the distribution's home directory, so Amelie uses the folder picker to choose her project folder. That browsing happens within the distribution, which is why the paths look like this:

```
/home/you/project
```

She navigates to her simulation folder and selects it as the project for the session.